An insurance startup receives a large pile of claim forms as PDFs every night. Its developer wrote a loop that sends the forms to Claude one by one and waits for each answer before starting the next. Nobody reads the results until morning, so all that waiting serves no purpose.

For high-volume PDF work like this, Claude Platform offers the Message Batches API, which processes many PDFs in one request. The developer builds a list with one entry per claim form, each carrying its own PDF and question, and submits the whole list at once. In the Python SDK, that call is `client.messages.batches.create(requests=[...])`. The batch runs asynchronously, meaning that answers do not come back with the call itself. The nightly job checks progress later and retrieves the results once processing ends.